**We inherited an iOS app with Zoom Virtual Agent that opens links through an `openURL` command. A colleague told me that's the old way and we shouldn't build on it. True?**

Your colleague is right. The virtual-agent iOS troubleshooting guide in the partner-built Zoom plugin, from Anthropic's knowledge-work-plugins repository, lists the issue under the heading "Deprecated `openURL` Command Drift". Its advice is to treat command-based URL opening as a fallback only. The preferred approach is DOM links (ordinary links in the page) and `window.open`, combined with delegate-driven routing, where delegate code decides how each navigation is handled. The `openURL` command can stay as a backup path, but it should not be the main way the app opens URLs.